A two-week swing mistaken for a trend is behind most bad ad advice, and the numbers from small ad accounts are noisy. Those are the views of a guide Anthropic wrote on reading an ad account without self-deception. To guard against the mistake, the guide lays out status cutoffs, the minimum volume of data needed before a conclusion, and the meaning of each signal. It is the diagnostics reference of the ad-manager skill in the Small Business plugin, found at `small-business/skills/ad-manager/reference/diagnostics.md` in the anthropics/knowledge-work-plugins repository on GitHub.